**Which labels a report has to handle**

Samuel, a finance analyst at a publishing house, is setting up a spreadsheet of staff requests for higher spending caps. He guessed at dropdown values such as "rejected" and "yearly", and the imported rows do not match them.

The values come from the `BetaSpendLimitIncreaseRequest` object, which the Claude API's beta organization API returns from Deny Spend Limit Increase Request. Its `status` field takes one of three strings: `"approved"`, `"denied"` or `"pending"`. Its `period` field also has three possibilities: `"daily"`, `"monthly"` or `"weekly"`.

Samuel should replace "rejected" with `denied` and remove "yearly", since the object has no such period. All six values are lowercase, so a row could read:

```json
{ "period": "daily", "status": "approved" }
```